**A feature flag flips between two calls**

Request 1 goes out with a flag off, and request 2 goes out with it on and one more tool declared. MCP connections, plugins and permissions can produce the same difference, and so can a schema or description filled in with changing text while every tool name stays put. Because a `thinking` block's `signature` records the set of tools on Claude API models with preserved thinking (Sonnet 5.5+, for one), reviewers read the tool declaration code, which builds `tools`, for these dependencies.